The work can be split between two people when the staff organization's admin has no role on the customer-traffic side. First, someone with admin rights in both organizations creates the link; customers already being covered doesn't remove this step. Then the staff-side admin takes over and handles setup in the Claude Console. That handoff is how an admin of only the internal organization gets the Enterprise Frontier Safeguards (EFS) beta for employees who use Claude.